**Are Sections 8-11 from the clinical-trial-protocol skill boilerplate, or tailored? What feeds them?**

They are meant to be tailored. The clinical-trial-protocol skill in Anthropic's anthropics/healthcare repository generates Sections 8-11, the operational, assessment and statistical parts of a protocol, by following the selected template's structure and adapting it to the specific intervention and indication. The template supplies the structure and the regulatory requirements. Four inputs supply the data: the sample size results in `waypoints/02_sample_size_calculation.json`, the intervention metadata, the clinical research summary produced earlier in the workflow, and the existing protocol draft. The output remains a preliminary protocol and does not constitute FDA or IRB determination or approval.